**Customers a platform should not link**

Before offering a customer the option to connect its Claude Console organization, a platform should check whether that customer needs HIPAA, FERPA, or CMEK coverage. If it does, the platform should leave it unlinked. A linked customer's Claude requests execute inside the platform's organization rather than the customer's own, so the customer's agreements, keys, and retention settings don't reach them. This restriction holds during the beta of Anthropic's linked billing.